Last week someone at a weather-alerts startup added a lifecycle rule to the bucket that Claude workspaces write into. Writes succeed, yet Anthropic reports the bucket as failing, and the incident ticket is set to close only when an all-clear message comes in.

Both puzzles have answers in how Claude Platform checks customer-owned storage. A changed setting, such as an added lifecycle rule, also fails Anthropic's daily check, so when writes still work, a changed setting is the thing to look for.

The ticket shouldn't depend on `external_storage.recovered`, the organization webhook event (beta, Claude API) for a bucket that passes again, because it might not arrive. The team should instead read `status.healthy` from `GET /v1/organizations/external_storage/{external_storage_id}` with the `anthropic-beta: efs-2026-10-01` header. That field usually stays `false` until the next check passes, even after the fix is in place.